The prefix `memver_` marks the ID of a memory version in Claude Managed Agents memory stores, a public beta feature. A memory store is a workspace-scoped collection of small text documents, called memories, that persists across sessions. Whenever a memory is created, updated or deleted, the platform writes a new memory version: an immutable snapshot tied to that one mutation. Taken together, these snapshots form an audit trail for the store and support point-in-time rollback.